A finance controller is tired of AI reports that count logins. Before approving more spending, he wants to know what kind of evidence would show a real return.

When Anthropic asked David Humphreys, CEO of TAMKO Building Products, how he knows AI is paying off, he said it "shows up in the plants and on the balance sheet." He listed a plant TAMKO doesn't have to build, five more points of uptime, millions of dollars out of inventory, and a new shingle developed in half the time. The unbuilt plant avoids about $60 million of capital, by his account, and the shingle is HailGuard. Humphreys added a further result on the software side: TAMKO has retired three software tools whose work Claude now does.